A junior associate opens a draft demand letter for a music publisher and finds blanks where the supporting cases should be. He wonders whether something broke and whether he should ask Claude to fill them in.

The blanks are intended. The draft came from the `/ip-legal:cease-desist` skill in the ip-legal plugin of Anthropic's claude-for-legal repository, which drafts and triages cease-and-desist letters but does not research citations. Under its instructions, placeholders stay as placeholders unless one of two things happens: the user provides authorities, or a connected research tool returns them. The skill states its reason directly: "Inventing cites is professional responsibility exposure." The associate therefore has two ways to complete the letter. He can find the authorities himself and give them to Claude, or he can work with a connected research tool that returns them.